**MCP as guidance for lawyers adopting AI**

MCP (Model Context Protocol) allows information from other systems to be pulled into Claude. Using it to connect knowledge sources is one piece of the practical guidance for lawyers and legal professionals adopting AI that Anthropic drew from the experience of Mark Pike, its Associate General Counsel. The advice appears in Anthropic's December 8, 2025 article on its legal team, which says that pulling in all this information means "surfacing the right context at the right time."